**Who wrote the history decides whether it can be edited**

A developer composing sample exchanges for a Claude Messages API prompt, or converting another system's transcript, is free to shape the messages. Replaying a real conversation that contains Claude's returned thinking blocks is different: each message must go back unchanged, `clear_at` included. In the authored case, check any one-turn system note that already has an assistant turn and a user message behind it, because the model will never receive it. Delete the note, or drop its `clear_at: "next_user_message"` setting (the turn-scoped beta, header `mid-conversation-system-clear-at-2026-08-21`) so that it renders on all requests.